A program that turns out to need one more permission can't get it by extending its existing Enterprise Admin API key, because a key in a Claude Enterprise organization accepts no additional scopes after creation. The way forward is a new key with the complete set, followed by switching the program over and deleting the old key. Listing all required scopes before clicking **Create key** avoids that replacement.